Critical Analysis is Page 2 of the Problem Ideation Document that the Intuition Pumps skill, part of Anthropic's bio-research plugin, instructs Claude to produce. It has six parts: Fixed vs. Floating Parameters, Key Assumptions & Risk Assessment, Traps Avoided, Alternative Approaches, Literature Context and Next Steps. Alternative Approaches gives a Plan B and a Plan C, while Next Steps names the first 3 concrete experiments or analyses.